**Q: What was Jamf most excited to try next with Claude Cowork?**

Nick Benyo, a software engineer at Jamf, called shared read/write between users the most exciting piece. He told Anthropic that most of Jamf's Claude Cowork work so far had been read-heavy. At the time of the interview, the team was exploring a skill that gives engineers a guided template to workshop ideas and walk through feasibility. The skill would then write the output to a persistence layer and use similarity search to connect each engineer with others working on something related. Benyo said such connections were happening by accident, and Jamf wanted discovery built into the workflow itself.